If two admin sources each list domains in `sandbox.network.allowedDomains` or rules in `permissions.allow`, Claude Code can apply the entries from both. If they disagree on a lock, for example `crossSessionInbound`, `availableModelsMatch`, `permissions.disableBypassPermissionsMode` or `allowManagedPermissionRulesOnly`, the strictest value wins whichever source holds it. A looser lock value counts only when nothing strict is set anywhere, and then only from the highest source. These are the list and lock rules that apply when the managed setting `managedSourcesBehavior` is `"merge"`, in Claude Code v2.1.242 or later.